Ahmed administers databases and wants Claude Code stopped from editing migration files that were already merged. He doesn't want the whole turn to end when that happens. He wants Claude to learn why and choose another approach.

A Claude Code agent hook (`type: "agent"`, experimental) on the `PreToolUse` event behaves this way. Its subagent inspects the codebase and answers in one of two shapes. To block the action, it returns:

```json
{ "ok": false, "reason": "..." }
```

Otherwise it returns `{ "ok": true }`.

On `ok: false`, Claude Code treats an agent hook as it treats a prompt hook with `continueOnBlock: true` on the same event. For `PreToolUse`, the tool call is denied and the reason goes back to Claude as the tool error, so Claude can adjust and continue. Ahmed sets nothing extra, since agent hooks have no `continueOnBlock` field.